A free tier and a self-serve trial are two things the Claude API does not have. A developer cannot start a trial alone, and new accounts arrive without free credits. Trials are a topic for Anthropic's sales team: anyone evaluating the Claude API for enterprise use can ask about one at claude.com/contact-sales.